A developer using the Claude Managed Agents beta may want to try another model or grant an extra tool for one run while leaving the shared agent definition as it is. A change that lives only inside a single session meets this need: the stored agent keeps its fields, and its version history gains no entry. The mechanism is the `agent_with_overrides` form, passed at session creation. Here the Python SDK clears the system prompt for one session:

```python
session = client.beta.sessions.create(
    agent={"type": "agent_with_overrides", "id": agent.id, "system": None},
    environment_id=environment_id,
)
```